**Does Desktop Commander have just one search tool? I figured there'd be a single "search" command and nothing else.**

It has four. Desktop Commander, an extension on the Claude marketplace that gives Claude access to files and the terminal on a local machine, lists these search tools:

```
start_search
get_more_search_results
stop_search
list_searches
```

As the names suggest, the work is divided into beginning a search (`start_search`), fetching further results (`get_more_search_results`), halting a search (`stop_search`) and listing searches (`list_searches`). No tool named simply "search" appears in the Desktop Commander tool list. The four search tools sit alongside the extension's file tools, such as `read_file` and `list_directory`, and its process tools, such as `start_process`.